"Try to export" and "enter some data" are too vague for the steps that reproduce a bug. A better step reads "Click the Export button in the top-right of the Dashboard page", and inputs, dates and IDs should appear as exact values. The steps should also open from a clean state, describing the account type, configuration and permissions at the start. These are the first three reproduction practices in the customer-escalation skill of Anthropic's customer-support plugin (anthropics/knowledge-work-plugins repository), which ranks good reproduction steps as the single most valuable part of a bug escalation.